**Forum thread: "Should my hotel concierge bot call a tool on every message?" (Claude API)**

> My bot translates for guests, explains local customs, says whether the spa has openings and gives the forecast. I planned to route everything through tools for consistency. Is that a good idea?

**Accepted answer**

Split those four jobs in two. A tool is an operation that Claude can request and that your code or Anthropic's servers run, and only half of your list needs one.

Spa openings and the forecast do. Today's weather is outside Claude's training data, and so are current prices and the contents of your booking database. Anything fresh, or anything specific to your system, has to be fetched by a tool. For the spa, tool use is the bridge between a guest's "is there a massage free at four?" and the reservation system that can answer it. Internal APIs and filesystems are reached the same way.

Translation and questions about customs do not need a tool. Tool use is a poor fit in three cases:

1. Claude can answer from training alone, as with translation, summarization and general knowledge.
2. The exchange is a one-shot question and answer with no side effects, so there is nothing to run.
3. The response is trivial, and the latency of calling a tool would dominate it.

The third case matters for a chat window. No tool call is cheaper than one extra round trip, and for a lightweight request such as translating "breakfast starts at seven", the overhead can be greater than the task. Let Claude answer those messages directly, and keep the tools for availability and weather.